# Worked example: reporting a 10% spot-check with ai-tool-handoff

This example uses illustrative numbers to show how the `ai-tool-handoff` skill, from the corporate-legal plugin in Anthropic's claude-for-legal repository, reports on clause extraction done by a bulk-review tool. Suppose Kira reads 500 contracts and flags 80 as containing a change-of-control clause. The team's practice profile, `~/.claude/plugins/config/claude-for-legal/corporate-legal/CLAUDE.md`, sets the trust level (how much checking the tool's output gets) to a 10% spot-check.

**Sampling.** A spot-check draws at random from the flagged documents, so 10% of 80 is 8. The skill tells Claude to check that 10% rather than 100%, since it is not meant to replace the tool's output wholesale with its own judgment. Each sampled clause is read and compared with Kira's extraction.

**Filling in QA.** The QA block of the summary has three fields: the trust level from the profile, the number of documents spot-checked and the error rate.

```markdown
**Trust level:** Spot-check 10%
**Sample size:** 8 docs spot-checked
**Error rate:** [X]% — [Accepted / Widened sample / Full re-review triggered]
```

One of the three outcomes is recorded next to the rate. A low error rate leads to accepting the batch, and finding errors leads to widening the sample. The remaining option is Full re-review triggered.

**Filling in Results.** Each clause type, such as change of control or assignment, gets three counts.

```markdown
| Clause type | Docs flagged | After judgment layer | Material |
|---|---|---|---|
| Change of control | 80 | [N actually triggered by deal structure] | [N above threshold] |
| Assignment | [N] | [N] | [N] |
```

The 80 is what Kira flagged. The next column comes from the judgment layer, the step that asks whether this particular deal triggers each provision, and for change of control it counts only clauses the deal structure actually triggers. The last column keeps those that exceed the materiality threshold.